What should be audited in the response handler of a bike-repair booking agent before it switches to Claude Sonnet 5.6? The handler assumes that the answer comes first, strips anything blank from history, and never looks at why generation ended. Any Claude Sonnet 5.6 response can start with `thinking` blocks, so all three habits need fixing.

1. Read content blocks by `type`. Reading `content[0].text` breaks when a `thinking` block is first.
2. In tool-use loops, pass each `thinking` block back unchanged, including empty ones.
3. Inspect the stop reason. Thinking counts toward `max_tokens`, so a response can stop with `stop_reason: "max_tokens"` before any text.

This Python SDK snippet covers the first and third checks:

```python
print(f"Stop reason: {response.stop_reason}")
for block in response.content:
    if block.type == "text":
        print(block.text)
```